**`rbac_role_assigned` and `rbac_role_permission_added`**

`rbac_role_assigned` and `rbac_role_permission_added` are examples of the RBAC (role-based access control) activity types in the Claude Compliance API Activity Feed. Querying those activity types is how historical role assignments and permission changes are audited. The present state of a role has its own endpoint: List Compliance Role Permissions returns the permissions that are granted to the role at the time of the call.